**Q: I was going to attach the Zoom Video SDK listener in Flutter once the call screen has finished loading, well after the join. That's fine, right?**

That is later than the partner-built Zoom plugin in anthropics/knowledge-work-plugins advises. Its Flutter Video SDK "Event Handling Pattern" example says to register the listener before joining the session or immediately after the join.

Registration is the first of three steps. The second is to map `EventType` values to handlers, so that each kind of event is matched with the function that deals with it. The third is to keep each handler's side-effects minimal and predictable. In your app, that means moving the registration up to the join, building the `EventType` mapping, and limiting what each handler does.